Ingrid manages the stored memories of a research agent. On some runs she wants the result written somewhere fresh, so that she can compare it with the original. On others she wants the existing store changed directly, without another copy to track. Her tooling is in TypeScript.

The relevant feature of the Anthropic TypeScript SDK is dreaming, supported since version 0.111.0 (2026-07-10). A dream is created with an input memory store. Version 0.117.0, released on 2026-08-13, added `output_behavior` to dream creation, and that option makes exactly her choice: create a new memory store, or update the input store in place.

For the comparison runs she picks the new memory store; for the others she picks the in-place update. Setting `output_behavior` requires version 0.117.0 or later, although dreaming itself dates from 0.111.0.